**Turning an async Python function into a tool for Claude**

To make an async function usable as a custom tool in the Python Agent SDK, write it so that it reads its inputs from a single dictionary and hands back a dictionary whose `content` key holds a list, such as one text item. Then decorate it with `@tool`. The object left behind after decoration is an `SdkMcpTool`, because `tool()` returns a decorator that wraps the function in that type.

```python
from claude_agent_sdk import tool


@tool("greet", "Greet a user", {"name": str})
async def greet(args):
    return {"content": [{"type": "text", "text": f"Hello, {args['name']}!"}]}
```

Here `args['name']` is the string input declared by `{"name": str}`.